**zod as a peer dependency of the Claude Agent SDK for TypeScript**

zod became a peer dependency of the Claude Agent SDK for TypeScript in version 0.1.10, with the range `^3.24.1`. Version 0.1.71 widened the choice by adding zod `^4.0.0` as a peer dependency option. The newer range was offered in addition to `^3.24.1` and did not replace it.